Stitching aerial photos into a field map takes a drone survey company's backend about ten minutes, and its farm-report agent sits frozen until the job ends. The developer has considered returning a fake "done" message and patching things up afterward. Async tools in the Claude API cover this case properly: the application answers the slow tool call right away and sends the real result later.

Support depends on the model, so check `async_tools.supported` in the `capabilities` object that the Models API (`models/list`) returns. When it is `false`, the API responds with a 400 error to any request containing either of these:

- the `wait_20261101` tool
- a `tool_result` block with `status: "running"`

A value of `true` means that the model supports async tools, although the API can still reject a request for another reason, such as a call that can't be async.